Even under an `auto` policy, a Claude Managed Agents tool call can be handed to you for a decision, which happens if the server comes to no determination about it. An `always_ask` policy also puts tool calls on hold for approval. Anyone attached from a terminal through `ant beta:sessions connect`, using version 1.32.0 or later of the `ant` CLI, sees the pending call signaled on the input line, which turns into **Allow tool call?**